**Questions and answers: surprising results with Claude Tag Bundles**

These answers apply to the Claude Tag API, a beta available only to Claude Enterprise organizations. A Bundle supplies Claude Tag with instructions, repositories, plugins, credentials, and domain entries.

*Each of our three Bundles holds 90 different plugins. Why don't all of them load in a session that uses the three?*
The loading limit belongs to the session. Claude Tag counts plugins across all of a session's Bundles, and once 200 are loaded, the session loads no more. Three Bundles of 90 total 270.

*I updated a domain entry to block access. Why did an organization restriction on adding refuse it?*
In organizations with restricted changes, adding or updating a credential or domain entry is always treated as a request that adds. The direction of the change doesn't matter, so narrowing or blocking access gets the same response as widening it.

*Are repository and plugin updates treated that way too?*
No. Those requests replace a list, and the API looks at whether the replacement adds an entry or only removes entries.

*So is a shorter plugin list always accepted?*
It isn't. With a restricted compliance configuration, such as zero data retention, every Bundle `POST` returns `403` with `compliance_configuration_restricted`. That covers a list that only drops entries as well as one that adds them.

*Can a restricted organization still delete a credential or a domain entry?*
The restrictions don't prevent those deletions. An organization that uses a customer-managed encryption key (CMEK) can still get a `403` on one. Before deleting, consider that creating the entry again is an adding request, which the restriction can refuse.